"Read the story in the box aloud" is the kind of line a teacher's script uses to refer to a student prompt without repeating it. In the lesson plan the script and the exact prompt sit next to each other, so a pointer is enough. On the student's own page, nothing but the student-facing wording appears, and tasks that are oral or led by the teacher leave no print. Anthropic's `k12-lesson-plan-creation` skill sets out this arrangement in its output contract, `references/output.md`.